**Agent updates and pinned subagent versions**

An update to a delegating agent in Claude Managed Agents (beta) treats the `predefined_agents` list, its roster of saved agents, according to whether the request includes it. When the update leaves the list out, the versions already pinned remain in place. Delegating to a newer version of a referenced agent requires an update whose `subagents.predefined_agents` list references that version, for example with an entry that names it explicitly:

```json
{ "type": "agent", "id": "agent_01Lm4cV8yQ2tNs7XbKdR5h", "version": 2 }
```

The list is part of the `multiagent_20261001` type, which Amazon Bedrock doesn't support.